**Markifact GA4 Audit: report only, or does it change things?**

It can change things, with two limits. According to its listing in the Claude plugin marketplace, GA4 Audit by Markifact "fixes what it can after your approval" in a Google Analytics 4 (GA4) property. The first limit is timing: the fixes follow the user's approval, so your consent comes before the plugin makes them. The second is reach: the listing's wording is "what it can", which is not a promise to resolve every problem found. The fixing is offered alongside the audit itself, in which the plugin runs 58 checks and scores each one Pass, Evaluate or Fail.